**Q: I'm writing my own MCP extension. Should the spec say anything about peers that haven't implemented it, or is that up to each implementer?**

Put it in the extension. Documenting the expected fallback behavior is good practice for a Model Context Protocol extension, because a side that supports it must either revert to core protocol behavior or, if the extension is mandatory, reject the request with an appropriate error when its peer lacks support.

Two cases show the range. A server offering UI-enhanced tools should still return meaningful text content to clients that don't support the UI extension. A server that requires a specific authentication extension, by contrast, can reject connections from clients that don't support it. Decide which of these your extension resembles and describe that behavior for implementers.